LiteLLM users, applications that stream summaries, and clients that wait for text share one step when migrating to Claude Opus 5.6: show progress and avoid timeouts. Any one of those three situations is enough for the step to apply. It covers Messages API code coming from Claude Opus 5.5, 5, 4.8, 4.7, 4.6, 4.5, 4.1, Claude Sonnet 5.5, or Claude Sonnet 5.